**Workspace pickers in MCP clients**

A user opens a project picker in a client application and chooses some directories and files for a server, or the application detects the workspace automatically from version control or project files and combines that with the picker. Interfaces like these are typical but optional, because the Model Context Protocol (MCP) leaves the interaction pattern up to each implementation. What such workspace or project configuration screens commonly expose to the server is a set of roots, part of the Roots feature deprecated as of protocol version `2026-07-28`.